**Q: How does rfq-to-quote work out what changed between an older part's model and the new drawing?**

In Anthropic's Claude for Manufacturing plugin, that job is Path B of the rfq-to-quote design step, used when a different part's model is named as the starting point for a drawing. It runs `design-space-explore/reference/adapt-prior-model.md`, the same mechanism that the `design-space-explore` skill uses for its variants.

The user opens the prior model in Fusion. Claude reads it, read-only: name, reference, version, parameters, bodies, sketches and unsaved changes. Claude then compares the model with the customer's drawing and lists every difference in one form: *parameter: prior value → drawing value, view and zone*.